When a stop and a restart collide on the same Claude Code background session, the stop wins. Suppose you open a session whose process isn't running, Claude Code starts bringing it back, and meanwhile `claude stop` from a second terminal halts it. Claude Code leaves it halted. Someone who meant to stop it has nothing left to do; someone who didn't can run `claude respawn <id>` or reopen the session's row in agent view. The message for this case reads:

```text
Session <id> was stopped while the respawn was in flight
```